**The CLI gave me a `session_...` ID, but inside the session the environment variable starts with `cse_`. Are these two different sessions?**

They are the same session, and only the prefix differs. In a Claude Code self-hosted environment (public beta on Team and Enterprise plans), `CLAUDE_CODE_REMOTE_SESSION_ID` is exported in `cse_...` form, while the CLI command that dispatches the session prints the ID in `session_...` form.

The test capture hook, a Stop hook that saves each turn's final reply, converts the prefix before naming its file:

```sh
sid=$(printf '%s' "${CLAUDE_CODE_REMOTE_SESSION_ID:-}" | sed 's/^cse_/session_/')
[ -n "$sid" ] || exit 0
```

The reply then lands in `$E2E_REPLY_DIR/<session_id>.txt` under the ID your test script got from the CLI. An empty ID makes the hook exit without writing.